**I don't want to deal with hosting or tunnels yet. Is there any way to just watch an MCP App working in Claude?**

Yes: run one of the finished example servers from the MCP Apps SDK on your own machine and connect it to Claude Desktop through the desktop app's configuration file. That route needs nothing hosted. Claude Desktop supports MCP Apps, the interactive UIs that MCP servers render inside a conversation, so you see the example's UI there.

This differs from adding a server by URL on claude.ai or in the desktop app. In that case Claude connects from Anthropic's infrastructure over the internet, so `localhost` isn't reachable and the server needs a public HTTPS URL or a tunnel. Claude Code isn't an option for viewing, because it calls tools as text and shows no UI.